**Q: I assumed every field on `BaseHookInput` was guaranteed. Is it safe to index `hook_input["permission_mode"]` in my Python Agent SDK hook?**

No. `BaseHookInput`, the `TypedDict` of fields shared by all hook inputs in `claude-agent-sdk`, marks three of its fields `NotRequired`, which means the key can be missing from the dictionary your callback gets:

- `permission_mode` (`str`) is the current permission mode.
- `prompt_id` (`str`) is the UUID of the user prompt being processed.
- `effort` (`HookEffort`) is the effort level when the hook runs.

Read these with `.get()` and handle the case where they are absent:

```python
def optional_context(hook_input):
    mode = hook_input.get("permission_mode")
    prompt_id = hook_input.get("prompt_id")
    effort = hook_input.get("effort")
    return mode, prompt_id, effort
```

Among the base fields, only `session_id`, `transcript_path` and `cwd` are required.